**Troubleshooting: a repository skill is missing from a Claude Managed Agents session**

*Symptom.* A session in Claude Managed Agents (beta) mounts a repository through a `github_repository` resource, yet the agent does not seem to have a skill that is committed there. A skill here means a directory with a `SKILL.md` instruction file.

*Check the path.* The startup scan accepts only `.claude/skills/<skill-name>/SKILL.md` at the repository root. Three near misses are skipped:

- `.claude/skills/SKILL.md` has no skill directory enclosing the file.
- `.claude/skills/tools/code-review/SKILL.md` is buried more than one level down.
- `skills/code-review/SKILL.md` uses a `skills` directory that is not inside `.claude`.

*Check whether `.claude/skills` is at the root.* One placed inside a package subdirectory goes unannounced when the session begins. Its skills may still turn up later, once the agent reads files in that part of the tree, which can explain a skill that appears only in some sessions.

*Check the agent's tools.* Discovery uses `read` from the agent toolset. The tool is enabled unless someone has disabled it, and without it no repository skill loads.

*Check the timing.* The scan happens a single time, at session start. A skill pushed after that moment is not picked up by the running session, and the remedy is to start a new one.

*Check the branch.* Skills come from whatever is checked out. That is the branch or commit named in the resource's `checkout` field (`Checkout` in C# and Go), or the default branch if the field is unset. A skill that exists only on a feature branch will be absent from a default-branch checkout.